How much outbound access should a session container have when Claude Code cloud sessions run on your own runners? It should reach the particular internal services its sessions depend on and a fixed set of hosts that the runner and its spawned session children contact, and nothing else. That set of hosts makes up the network requirements for self-hosted environments, which Team and Enterprise plans can use in public beta. Deployments behind a self-hosted Agent Proxy use a narrower limit, called the runner egress rule.